A coworking space passes visitors' kiosk messages to an agent that can issue door codes. The developer lets the server judge each action and expects it to treat a stranger's typing with suspicion.

The `auto` permission policy in Claude Managed Agents (beta), under which the server allows, denies or pauses each tool call, treats text in `user.message` events as your instruction. That includes end-user text you relay, so a visitor's words are handled as the developer's instruction. The description in a `user.define_outcome` event is treated the same way. `auto` can also read earlier tool results, and text in a result, such as a note in a booking record, can influence how the server evaluates a later call.

Since neither visitor text nor tool-result text should be enough to issue a code, the door-code tool gets `always_ask`, which holds each call for approval.